**Remote Control and `/design-sync` behind the Claude apps gateway**

Remote Control and `/design-sync` are two Claude Code features that don't work in sessions connected through the Claude apps gateway, the self-hosted service between the CLI and an organization's model provider. For Remote Control, the CLI shows an error naming the gateway. `/design-sync` is unavailable because it needs claude.ai, and the CLI doesn't contact claude.ai on gateway sessions.